Create Bundle is the Claude Tag endpoint in Anthropic's beta organization API that adds a Bundle, a resource that can hold Plugins, GitHub repository access, credentials and domains.

```
POST /v1/organizations/claude_tag/bundles
```

The Bundle it creates starts empty: it grants nothing and is not attached to anything. The request returns 400 if the organization already has 400 or more Bundles.